Before a GitHub Actions job on `ubuntu-latest` can apply Claude API resource files, it needs the command-line tool, and a pinned release keeps the version fixed. One piped command does the work: `curl` downloads the Linux amd64 tarball for the chosen version, and `tar` unpacks a single file into `/usr/local/bin`. That file is `ant`, the CLI that provides `ant apply` from version 1.30.0 on.

```yaml
- name: Install the ant CLI
  run: |
    VERSION=2.24.0
    curl -fsSL "https://github.com/anthropics/anthropic-cli/releases/download/v${VERSION}/ant_${VERSION}_linux_amd64.tar.gz" | sudo tar -xz -C /usr/local/bin ant
```